Which Claude models should C# code opt in so that a refusal can be re-served by a recommended model? Two Sonnets (`claude-sonnet-5-5`, `claude-sonnet-5-6`), three Opus models (`claude-opus-5`, `claude-opus-5-5`, `claude-opus-5-6`) and two Fables (`claude-fable-5-1`, `claude-fable-5-2`). The platform must be the Claude API or Claude Models on Google Cloud (Anthropic managed), as no others are documented. Refusals in categories lacking a recommended fallback remain refusals. The beta feature is server-side refusal fallback, set on `client.Beta.Messages` in the Anthropic C# SDK.

```csharp
Model = "claude-fable-5-2",
Betas = ["server-side-fallback-2026-07-01"],
Fallbacks = new Default(),
```